**Self-test: appending updates to a Claude API conversation**

All three questions assume a model with preserved thinking, where editing `system`, `tools`, or an earlier message can make later thinking invalid and lead to a 400 error.

**Question 1.** Twenty turns in, the backend behind your `get_weather` tool ships a new input schema. How do you give Claude the new version?

*Answer.* Define the tool in a `tool_addition` block of a system message, and send the beta header `inline-tools-2026-09-15`. The same method serves a tool you first learn of partway through the conversation.

**Question 2.** A user links a ticketing system mid-session, and you want to reach its MCP server through the MCP connector. You send only `inline-tools-2026-09-15`. What is missing?

*Answer.* A second beta header. A late MCP connection defines the server's `mcp_toolset` in a `tool_addition` block and needs `inline-tools-2026-09-15` together with either `mcp-client-2026-09-15` or `mcp-client-2026-11-21`.

**Question 3.** During a tool loop, your application learns that a deployment target changed, and the user also types "skip the slow tests." You plan to put both in one `role: "system"` message. Which part is risky, and on which models?

*Answer.* The user's sentence. The deployment target is a value from you, the operator, so a system message suits it. A user's words in a system message after tool results can be ignored as a prompt injection by Claude Sonnet 5.5 and Claude Haiku 5.5, so they belong in a user message. Operator text has a limit too: Claude Sonnet 5.5 can ignore your own instructions and reminders in the same way if one follows every tool result.